**Q: Can one tool be made off-limits to tool result clearing? My Go service lost search results that Claude needed later, and I'm guessing that protecting them is free.**

You can protect them, but it costs context. In Claude API context editing (beta, header `context-management-2025-06-27`), the `clear_tool_uses_20250919` strategy has an `exclude_tools` option that takes a list of tool names. Results from a listed tool are never cleared, so they keep taking up space in the context window.

The spelling depends on the SDK: Go and C# use `ExcludeTools`, while Java and PHP use `excludeTools`. As JSON, the edit looks like this:

```json
{
  "type": "clear_tool_uses_20250919",
  "exclude_tools": ["web_search"]
}
```

Reach for this option when Claude loses something that it needs from a particular tool's output.